`BatchCreateParams`, `MessageBatch`, `BatchResultsParams` and `MessageBatchIndividualResponse` are the Batch API types of the Claude API Java SDK. Their package is `com.anthropic.models.messages.batches`, one level below the package that holds the non-beta message types such as `Message` and `MessageCreateParams`. Each import path therefore ends in `.batches` before the class name.

```java
import com.anthropic.models.messages.batches.BatchCreateParams;
import com.anthropic.models.messages.batches.BatchResultsParams;
import com.anthropic.models.messages.batches.MessageBatch;
import com.anthropic.models.messages.batches.MessageBatchIndividualResponse;
```